Passing `activity_types[]=cmek_preserve` to the Compliance API endpoint `/v1/compliance/activities` returns the content preservation events that Access Transparency has written for your Claude Platform organization. These events record Anthropic keeping content beyond the standard retention window. The request has the same form as the one for `anthropic_access` events, with only the activity type changed. This curl command sets a limit of 50:

```bash
curl --fail-with-body -sS -G \
  "https://api.anthropic.com/v1/compliance/activities" \
  --data-urlencode "activity_types[]=cmek_preserve" \
  --data-urlencode "limit=50" \
  -H "x-api-key: $ANTHROPIC_COMPLIANCE_ACCESS_KEY" \
  -H "anthropic-version: 2026-10-21"
```